**I'm new to the Claude Agent SDK in Python. Is there one place where the model, prompt, tools and everything else get configured?**

`ClaudeAgentOptions`, imported from `claude_agent_sdk`, assembles the agent's configuration. Its fields include `model`, `system_prompt`, `mcp_servers`, `allowed_tools`, `agents`, `hooks` and `permission_mode`.

```python
from claude_agent_sdk import ClaudeAgentOptions

options = ClaudeAgentOptions(
    model="claude-sonnet-4-6",
    system_prompt="You are ...",
    mcp_servers={"myserver": my_server},
    allowed_tools=["mcp__myserver__tool_name", "Task"],
    agents={"researcher": researcher},
    hooks={"UserPromptSubmit": [matcher]},
    permission_mode="bypassPermissions",
)
```

Three names are objects built beforehand: `my_server` is a tool bundle from `create_sdk_mcp_server`, `researcher` is a sub-agent from `AgentDefinition`, and `matcher` is a `HookMatcher` wrapping a hook function. The strings `"claude-sonnet-4-6"` and `"bypassPermissions"` are example values. The finished object goes to `ClaudeSDKClient(options=options)`.